The `inspection-to-capa` skill in Claude for Manufacturing runs its history search (step 3) automatically when the nonconformance report (NCR) is written, not when someone asks, because "the moment of detection is the only moment anyone is looking." Since the search belongs to the NCR, it still runs while the chain waits at Gate 1 for the quality owner's confirmation. The skill names whether the earlier fix held as the chain's highest-value single line: a recurrence after a closed CAPA (corrective action) is materially different from a first occurrence and changes what happens next.